Two attestations on a failing automatic check lead to opposite results in the Compliance API's Security posture response. Accepting the risk yields `status` `failed_check_accepted_risk` and counts as `passed`, like `attested_accepted_risk` on a manual control. Marking the control Completed turns it to Passed on the Security posture page only; the API still reports `failed`, which can push the failed count above the page's and the passed count below it. A control attested as Failed (`control_failed`) also reports `failed`. The field holding these results is `rating`.